**Questions and answers: "Voice and Intelligence: Building the Human Interface for Customer Experience"**

**Who speaks, and how is it offered?**
Marius Buleandra of Anthropic's Applied AI Team talks with Vapi's CTO and Co-Founder, Nikhil Gupta. The webinar is on claude.com and is available on demand. The two discuss real-time voice meeting frontier intelligence and the opportunities this creates in conversations with customers.

**What does it say about voice as a channel?**
The webinar page calls voice "the highest-intent channel" and states that CSAT (customer satisfaction) has not moved in a decade. The reasons for both points make up the first listed topic.

**Where does Claude come in?**
Claude is named as an example of a frontier LLM, or large language model. One topic is how such models are joined with real-time voice infrastructure to form a "genuinely human interface," which is the page's phrase.

**Which use cases does it address?**
According to the page, Vapi and Claude are uniquely suited for use cases that run "from inbound support to outbound qualification and complex multi-step tasks."

**Are any numbers given?**
The page states that it is built on the platform behind 1 billion+ calls and 1M+ developers.

**Does it deal with planning?**
Yes. The fourth and final topic on the page's list is where voice AI goes next, together with how to position a team for it.